Primary Owners on a Claude for Work plan (Team or Enterprise) have the ability to remove a member's access to the plan account if necessary. A Primary Owner is designated by the organization to manage members' Work accounts and the associated data, and taking away a member's access is one of the controls that comes with the role.